Thandiwe, a developer, keeps one shared folder of reference templates and points several of her Claude add-ons at it with file-system shortcuts so that she never has duplicates. After she uploads one of those add-ons to the desktop app, the templates are missing from it.

The shortcuts are symbolic links, and Claude Desktop on third-party (3P) handles them strictly on upload. Version 20.10192.0 or later leaves symbolic links out of the plugins and skills that users upload. An upload has to contain the files themselves.

Before uploading again, Thandiwe replaces each link with a real copy of the template, so that the plugin or skill carries everything it needs. In Claude Desktop 19.39161.1 or later, she uploads either kind with **Upload plugin** in the **Add** menu of the **Plugins** page.